**Web search stopped working in Claude Desktop after we changed our Claude apps gateway policy. We never denied it. Is this a bug?**

It may be expected behavior, depending on what the policy now contains. When a policy has a `desktop` key, which opts it in to serving Claude Desktop, and also has a `code` block that holds settings, the WebSearch tool is turned off. The effect isn't limited to the Code tab: it covers Cowork, Chat, and the Code tab. Open `gateway.yaml` and look at the policy that matches the affected users. If it has a `desktop` key next to a `code` block with settings in it, for instance after renaming `cli` to `code`, that combination accounts for the missing tool.